Web page (.html) is one of the Download formats for a Claude Slides deck. The file it produces plays in a browser the way Present, the full-screen playback inside Claude, plays the deck. It also keeps the slide transitions, which the PowerPoint downloads leave out. You can send the file to someone who can't open the deck's share link.